A graduate student preparing a literature review on urban transit keeps running into one-time web chores: reading one report, finding recent coverage, listing the pages a city agency has published, and collecting a whole archive section.

All four fall to the Web Expert skill of the Nimble plugin for Claude, which handles one-off fetches, real-time lookups and live research. It can extract content from any URL, which takes care of the report. It runs web searches, which finds the coverage. Site mapping discovers URLs, giving him the list of the agency's pages. For the archive, it can bulk-crawl entire website sections. He reaches these by asking Claude in plain words, for example to scrape a given URL or to map the URLs on a site.